**My chat app sits blank for ages while Claude reasons. Can the Claude API tell users what it's busy with?**

Yes. The Claude Messages API has a beta feature called thinking titles for this situation. A thinking title is a short status line that says what Claude is working on, such as "Outlining the provisioning and replication setup step." Titles stream while Claude thinks, so your interface can put something meaningful on screen during long reasoning and doesn't have to stay empty until the answer text begins. You turn the feature on by streaming the request, setting `thinking.display` to `"titles"`, and sending the `thinking-display-titles-2026-12-01` beta with each request. It works on Claude 4 and later models.